A security firm belongs to the Cyber Verification Program. It is now shipping an iPhone companion app that calls Claude straight from the device, and the product manager expects the app to inherit the firm's special access.

The app does not inherit it. It authenticates with App Attest, the method in which an iOS or macOS installation proves that it is genuine and receives a Claude API token. Such an app may call any Claude model that is available to all customers. It can't use relaxed safeguards, and it can't use models that need special access, such as Claude Mythos models.

The reason is that anyone can install the app. The restriction holds even when the organization has that access through the Cyber Verification Program or a similar program, so the firm should design the app around a generally available Claude model.